Letting an agent read a competitor's pricing site under `limited` networking in Claude Managed Agents has a side effect worth knowing: the sandbox gains access to that host too, not just `web_search` and `web_fetch`. One list governs both, and its name is `allowed_hosts`. The web tools cannot reach a site that is missing from it, so each site the job reads must be entered there.